**My Zoom integration started failing on scopes partway through a run. My instinct is to stop and redo the authorization before going further. Is that the right move?**

That is what the Zoom plugin for Claude advises. In Anthropic's knowledge-work-plugins repository, the runbook for the plugin's `general` skill (`skills/general/RUNBOOK.md`) covers this case in its fast decision tree: when scope or auth failures occur in execution, pause and re-authorize with the correct app type and scopes. The re-authorization has two things to get right. One is the app type, and the other is the set of scopes, meaning the permissions granted to the app.